Suppose a shared internal library must emit the same OpenTelemetry spans no matter which platform a product team uses to reach Claude, whether Microsoft Foundry, Amazon Bedrock, or either Google Cloud offering. Which API can it count on having Anthropic SDK tracing listed everywhere? Managed Agents cannot fill that role, as four platforms leave it out. The Messages API can: SDK tracing is available for it on every supported platform and with every Claude model.